**Classifiers you don't have to define**

Not every Claude Approvals rule that depends on a question about the change needs a custom classifier. Anthropic provides two ready-made ones with the product, and a rule picks one up when its name appears in the rule's condition in `.claude/approvals.yml`. The names to write are `claude/code_review`, which reports whether Code Review passed, and `claude/diff`. Both belong to Claude Approvals, currently in public beta for organizations with a Team or Enterprise plan.